**How do I disconnect a workstation's Claude Code from Claude for Government? Just delete the policy?**

Removing the policy is the second of two steps. First, have the device's users sign out of the Claude Code command-line tool by running this in a terminal:

```bash
claude auth logout
```

After they have signed out, remove the managed settings. These are the administrator-placed settings, containing `forceLoginMethod` and `forceLoginGatewayUrl`, that send users to the agency's Claude for Government gateway sign-in. They sit in a system file, a macOS configuration profile, or a machine-level Windows policy, depending on how you deployed them. Claude Code is in early access in Claude for Government.